Administrators who need to set which Model Context Protocol (MCP) servers are approved, and what access policy applies to each, can do that work in their existing identity management tools. The list of approved servers and the per-server policies are kept as a registry by the enterprise identity provider. This centralized policy arrangement is one of the key aspects of MCP's Enterprise-Managed Authorization extension.